**I want an agent to refactor a codebase. Normally I'd attach the GitHub repo or upload the files. What's the equivalent for Claude Managed Agents on Amazon Bedrock?**

Neither route exists in this beta. GitHub repository resources are not available on Amazon Bedrock, and there is no Files API to upload to.

Place the code where the session can reach it, then name it when you create the session. A new session names files and folders in the sandbox, the place where its tools run. If the sandbox is Amazon Bedrock AgentCore Runtime, the session can instead name files and folders in Amazon S3 buckets. The S3 option depends on AgentCore Runtime, so when tools run on your own machine, keep the code in the sandbox.